`@browser` hands Claude a browser task in the Claude Code VS Code extension. It is typed in the prompt box of the chat panel, followed by a description of the task, such as testing a web app or reading console logs. Claude then does the work in the user's Chrome browser. The Claude in Chrome prerequisites should be checked before `@browser` is used.